Certificate requirements for a Claude Enterprise MCP tunnel are rules that your certificate authority (CA) and your server certificate have to meet. They matter to an organization that supplies its own certificates for the tunnel, which links private Model Context Protocol (MCP) servers to claude.ai. Supplying them is the alternative to the tunnel certificate API, a beta API that the stack's `setup` component uses otherwise.